A freelance web developer finishes a task with Claude, reads the answer, and often sits for a minute deciding what to ask next. She would like a short list of sensible follow-ups waiting for her each time.

The next-steps plugin, found in the anthropics/claude-plugins-community GitHub repository, does this. After each turn, it suggests up to three next prompts above the input box. A list looks like this:

```
next:
  1: run the tests you just wrote
  2: do the same for the settings page
  3: /code-review high
  0: dismiss
```

Three is the maximum, so a turn can bring fewer. The numbered lines are candidate prompts, and the last line clears the list. The anthropics/claude-plugins-community repository is marked deprecated, and its README points users to claude.ai/plugins to find plugins.